A procurement manager comparing AI vendors asks what a customer got from its supplier besides access to a model. Anthropic's case study on Grab offers one customer's account. Grab, which uses Claude in the Merchant AI Assistant that advises its merchant partners, valued Anthropic's approach to problem-solving. The collaboration extended beyond simply licensing technology, and the case study names two things it included: architectural support and shared evaluation frameworks. Chris Collard, Product Manager at Grab, described the relationship this way: "Anthropic works alongside our teams to solve business challenges, making them a true strategic collaborator in our AI journey." The manager can note this as Grab's description of its own experience, which counted in its decision in addition to how Claude models performed in Grab's evaluations.